Sometimes the constraint check on a customer's request for quote halts the intake sequence early, before any questions for the customer have been drafted. The claude-for-manufacturing plugin records that outcome on the intake form handed from `customer-inquiry-intake` to `quote-build`. It uses a boolean that must be present on each form and is set to true in exactly this case: `hard_disqualifier_stopped`.